"Quick Probes" is the sixth part of the Video SDK Flutter preflight runbook in the partner-built Zoom plugin (anthropics/knowledge-work-plugins). It names three probes. First, token issuance and the join flow succeed once end-to-end. Second, audio/video publish-subscribe operations complete with the expected callbacks. Third, leaving and rejoining works without leaked listener or stream state.